**The Code session sandbox in Claude Desktop, by platform**

The Code session sandbox in Claude Desktop consists of a network sandbox and a filesystem sandbox that limit shell commands, and it behaves differently on each kind of machine:

* **macOS**: both sandboxes apply.
* **Linux devices and Linux SSH hosts**: the sandboxes depend on two packages, `bubblewrap` and `socat`. Commands run unsandboxed when the packages are missing.
* **Windows devices**: Claude Code doesn't sandbox shell commands.